The Claude API offers compaction, the summarizing of older conversation context, in beta through both the Messages API and Managed Agents for these models:

- Claude Opus 5.6, 5.5, 5, 4.8, 4.7 and 4.6
- Claude Sonnet 5.6, 5.5, 5 and 4.6
- Claude Haiku 5.5
- Claude Fable 5.2, 5.1 and 5
- Claude Mythos 5.2, 5.1, 5 and Claude Mythos Preview

Managed Agents supports Claude Haiku 4.5 as well. No other platform lists Claude Mythos Preview for compaction.